A `400` error reading `Workspace limit reached` means that a Claude Platform organization tried to create a workspace while already holding the maximum. Archived workspaces are not part of the tally, and neither is the default workspace. For more room beyond the maximum, the organization contacts its account team. The limit behind this error is 1,000 workspaces per organization by default.